**Q: Long-time Modal user here. My assumption is that once Claude kicks something off through the connector, it can also check on how it's going and look things up in the docs. Correct?**

Yes. Besides taking actions, the Modal connector for Claude lets Claude list the apps in your Modal workspace, check on function calls that are running, and check on running Sandboxes. It can also search the Modal documentation while it works, so it can look up how something behaves in the middle of a task. Three of the connector's tools deal with the docs: `modal_docs_search`, `modal_docs_list`, and `modal_docs_fetch`.